Claude for Education, Anthropic's version of Claude tailored for higher education institutions, launched with three things. The first was Learning mode. The second was campus-wide access at Northeastern University, the London School of Economics and Political Science, and Champlain College. New programs for students made up the third part of the launch.